The Figma interactive connector lets a Claude user turn text and images into visual diagrams by prompting. The diagrams are made in FigJam, and Anthropic's examples are flow charts and Gantt charts. Figma was on the list of interactive connectors, tools that open inside the conversation through MCP Apps, that Anthropic published on January 26, 2026.